When the server omits a key from a stream, the fixture for that stream should omit it too, not include it with the value `null`. Fixtures in general are built from what the server sends, with keys and IDs that are plainly fake. Any environment variable or other process state that a test alters has to be restored by that test, and cases whose only difference is their input belong in a single parameterized test. These practices come from the testing rules of the `CLAUDE.md` in anthropic-sdk-rust.